**Claude Tag labels the origin of each part of a deal answer**

Claude Tag, the @Claude that teams add to a channel, combines two kinds of material when it answers a question about a deal or account in a channel with a connected CRM. Some of it comes from the CRM record and some from what teammates said in the channel. The answer states which part came from the record and which part came from the conversation, so a reader can tell the two apart.